RAINN (the Rape, Abuse & Incest National Network) runs on AWS and uses Claude Code through Amazon Bedrock. CTO William Bondurant said Claude Code changes how much his engineers can take on and how fast. By his account, they can spin up a "council of agents" to write code for an integration such as the encrypted messaging app Signal, working from a clear spec and reviewing everything before it ships.